**Design note: an Anthropic-format gateway for our Claude Code rollout**

*Context.* The platform team is working through Anthropic's admin checklist for rolling out an LLM gateway to an organization. For the technical contract between Claude Code and the gateway, the checklist relies on the Claude Code gateway compatibility guide, so the requirements below come from it.

*Format.* We will expose the Anthropic Messages format. A gateway of this kind implements the Messages API, and developers point Claude Code at it with `ANTHROPIC_BASE_URL`.

*Endpoints.* We must serve `/v1/messages`. The `/v1/messages/count_tokens` endpoint is optional, and without it Claude Code estimates context usage from character counts.

*Forwarding.* The `anthropic-beta` and `anthropic-version` request headers pass through unchanged. `Authorization` also passes through unchanged when a claude.ai login authenticates the request to Anthropic.

*Model discovery.* Discovery, which adds the gateway's models to the list that `/model` opens, applies only to the Anthropic Messages format. It does not run when any `CLAUDE_CODE_USE_*` provider variable is set, even alongside `ANTHROPIC_BASE_URL`. Claude Code sends `GET /v1/models?limit=1000` with a default timeout of 3 seconds and treats any redirect as a failure, including `http` to `https`. We therefore serve the endpoint directly at the base URL, returning a body in this shape:

```json
{
  "data": [
    {
      "id": "claude-sonnet-4-6",
      "display_name": "Claude Sonnet 4.6",
      "description": "Default model for everyday coding tasks"
    },
    { "id": "claude-opus-4-8" }
  ]
}
```

Claude Code v2.1.223 and later keep an entry when its `id` contains `claude` or `anthropic` anywhere, matched case-insensitively. Earlier versions kept only IDs that began with one of those strings.